Teams that keep contracts in Agiloft, an Ironclad alternative, iManage or a Google Drive of signed PDFs should swap the MCP endpoint before using Anthropic's contract-renewal cookbook for `POST /v1/agents`. The reason is that the cookbook follows its paired commercial-legal plugin in treating Ironclad as the contract lifecycle management system (CLM) of record. This template is Renewal Watcher in the anthropics/claude-for-legal repository, described by its README as a cookbook rather than a product, and built from the same source as the `renewal-tracker` skill and the `renewal-watcher` Claude Code agent.